**When to use a Claude Code subagent instead of a skill**

Subagents in Claude Code run in a separate context, receive a task, and return results. They are the right choice over skills in three cases: a task should be delegated to a separate execution context, the work needs different tool access than the main conversation has, or the delegated work should be isolated from the main context. Skills, in comparison, add their instructions to the current conversation.